**Q: Out of habit I tear down my own resources first and call the parent's cleanup last. Does that order work for `close()` in my computer toolset driver?**

Reverse it here. When you override `close()` in a subclass of `BetaAbstractComputerToolset20260801`, the beta base class for desktop drivers in the Anthropic TypeScript SDK, call `await super.close()` first. The parent method waits for tool calls that are still in flight, so your backend, such as a VNC client, needs to stay open until it returns. Close the backend afterwards:

```ts
override async close() {
  await super.close(); // first: it waits for calls in flight
  await this.backend.close();
}
```

Calling `close()` on the driver is also your job, because the SDK's tool runner never does it.